A team building a support agent may want saved notes about customer contact preferences and nothing else. A sentence in the prompt expresses that: "Only write down information relevant to customer contact preferences in your memory system." The general pattern swaps in any subject, as in "Only write down information relevant to <topic> in your memory system." Prompting like this is how developers guide what Claude records through the memory tool of the Claude API, which stores files under `/memories` for use in later conversations.